A computer's own endpoint detection and response (EDR) sensor has no view into the virtual machine that Claude Cowork uses to run code, even though that virtual machine is on the same computer. Placing an organization's EDR sensor inside the virtual machine is the purpose of the Claude Cowork EDR sensor beta, dated November 2, 2026.